**Avoiding a fallback to the default permission mode**

Claude Code falls back to its default permission mode when `--permission-mode auto` is paired with a model that is too old, according to `CLAUDE.md` in the anthropics/claude-code repository. This matters for the repository's GitHub Actions workflows, where each step running the Claude Code action passes that option in `claude_args`. To keep auto permission mode in effect, the file tells coding agents which models to choose: a workflow should run on `claude-opus-4-6` or something newer.